**Q: I keep hearing about "routines" in Claude Code from the Code w/ Claude 2026 lineup. What are they supposed to do for me?**

The description of the Code w/ Claude 2026 session "Stop babysitting your agents" pitches routines as the feature that makes Claude Code proactive. In its words, routines turn Claude Code into "a proactive teammate that reads your repo and opens a PR before you've opened your laptop." A PR is a pull request. So the picture the session paints is of Claude Code going through a developer's repository and having a pull request open before that developer has even opened their laptop. That characterization of routines comes from the session's own description.